Setting up Vertex AI and making a request to Claude are the starting tasks for someone calling Claude through Google Cloud. Those two topics, together with API access, multi-turn conversations, system prompts, temperature, streamed responses, control of model output and structured data, are taught in one Claude Academy module. It is named "Accessing Claude with the API" and opens the course "Claude with Google Cloud's Vertex AI".